**Q: I'm doing yes/no classification with the Claude API, so I set `max_tokens` very small. Some responses end with no text at all. What did I break?**

Thinking probably used up the allowance. The `max_tokens` parameter caps a single response, and thinking tokens count toward that cap. Many Claude models think by default, so a tight limit can end the response before any answer text appears. Leave room for thinking even when the answer is one word.

Your bill follows the tokens actually generated, not the size of the cap. If the goal is to keep classification cheap, lower the effort parameter, which governs how much thinking, tool calling, and self-verification the model does. Lower effort usually generates fewer tokens. Treat any response ending in `stop_reason: max_tokens` as a failure.